**PreToolUse, Stop and SessionStart: Claude Code hooks beyond formatting**

Three hook events extend Claude Code hooks past auto-formatting, which usually lives in PostToolUse. PreToolUse fires before a tool call and guards it by blocking or rewriting it. Stop fires when Claude wants to end its turn and can refuse until a condition is met, for instance by exiting with code 2. SessionStart with the `compact` matcher runs right after compaction and puts its printed output back into context, preserving state.